# EFS and HIPAA readiness compared: why they end up in different Claude API organizations

Anthropic's data handling arrangements for the Claude API include HIPAA readiness and Enterprise Frontier Safeguards (EFS; EFS ZDR, its zero data retention arrangement, is in beta). HIPAA readiness supports work with protected health information (PHI) under a Business Associate Agreement (BAA). A company interested in both has to plan its organizations around three rules.

| Question | HIPAA readiness | EFS |
|---|---|---|
| May PHI be sent? | Yes, through eligible features under a signed BAA | No, never to a workspace that uses EFS |
| Status under the BAA | Eligible features are covered | Not covered, and not a HIPAA-eligible service |
| Lasting effect on the organization | Permanent once enabled; an administrator can't disable it | A no-PHI confirmation made to get EFS adds a record that blocks HIPAA readiness |

The first rule concerns data: an EFS workspace is never a destination for PHI.

The second concerns the record. When a company confirms that an organization doesn't process PHI in order to get EFS for it, Anthropic records the confirmation. Both setup paths are then closed to that organization: self-serve enablement in the Claude Console and a negotiated BAA. The Console also stops showing it the **HIPAA compliance** card. PHI workloads need another organization.

The third concerns scope. HIPAA readiness is enforced across a whole organization, so a company that wants general-purpose API access alongside HIPAA-ready access should keep one organization for each.

For a company with both kinds of workload, these rules give a clear layout. PHI goes to a dedicated HIPAA-enabled organization, created with the understanding that the setting can't be reversed. The organization that made the no-PHI confirmation carries only work that involves no PHI.